Choosing among AWS routes to Claude for a retrieval application depends on the API that will receive the search results. If the application sends `search_result` blocks (its own text plus a source and title) through the Messages API, all three routes work, including Amazon Bedrock and Amazon Bedrock (bedrock-runtime). If it needs those blocks in Managed Agents, the two Bedrock platforms don't list that support. The AWS option that lists both APIs is Claude Platform on AWS.